The `skills` list inside `container` has a size limit on the Claude Messages API: up to 20 Agent Skills for each request. Agent Skills are organized folders of instructions, scripts, and resources that extend Claude and run through the code execution tool. A request that names all four Anthropic Skills (`pptx`, `xlsx`, `docx`, and `pdf`) has used 4 of the 20 places, which leaves 16 for custom Skills.